# Worked example: finding the baseline version of Anthropic.Bedrock for a C# project

**Problem.** A developer inherits a C# application pinned to version 0.2.0 of the Anthropic SDK's Anthropic.Bedrock package. The new requirements are the Bedrock Mantle client with an auth header, the model claude-opus-4-7, auth profiles, and webhooks. Which release is the earliest that follows the introduction of all four?

**Step 1: The Mantle client.** The pinned version, 0.2.0 (2026-04-07), is the one that created the Bedrock Mantle client. The auth header for that client came in 0.4.0 (2026-04-14), so the baseline moves to 0.4.0.

**Step 2: The model.** Version 0.5.0 (2026-04-16) added claude-opus-4-7, as well as `user_profiles` and token budgets. The baseline becomes 0.5.0.

**Step 3: Auth profiles.** These are not the same entry as `user_profiles`. Auth profiles were added to the client in 0.7.0 (2026-05-05), alongside interactive OAuth and Workload Identity Federation. The baseline rises to 0.7.0.

**Step 4: Webhooks.** Claude Managed Agents (CMA) support began in 0.3.0 (2026-04-08), and the CMA Memory public beta followed in 0.6.0 (2026-04-23). Webhooks arrived in 0.8.0 (2026-05-06), in the same entry as vault validation and Managed Agents multiagents and outcomes.

**Answer.** The baseline is 0.8.0.

**Variation.** Suppose the project also needs Managed Agents deployments or environment variable credentials. Both were added in 0.10.0 (2026-06-09), which makes 0.10.0 the new answer.